If Claude Desktop refuses to call a tool after a reconnect, the remedy depends on what changed. Renamed tools call for a new session; missing tools call for quitting and reopening Claude after the server or gateway lists the full set again. The refusal comes from a rule for connector calls that version 18.19841.1 added to third-party (3P) deployments on 2026-12-01: a tool absent from the server's list at its last connection can't be called.